**Known Risks and Known Benefits Compared: Sections 2.3.1 and 2.3.2 of the FDA Clinical Protocol Template**

`FDA-Clinical-Protocol-Template.md`, the NIH/FDA template for Phase 2 and 3 drug and device trials bundled with the clinical-trial-protocol skill in Anthropic's anthropics/healthcare repository, leaves Section 2.3 Risk/Benefit Assessment itself empty. Three subsections carry the text: 2.3.1 on known potential risks, 2.3.2 on known potential benefits, and 2.3.3, which assesses the two. The first two mirror each other, with a few differences.

**Where they match.** Both follow the same order of evidence. A licensed or approved product's package insert or device labeling comes first if it is available. For an investigational product, the Investigator's Brochure (IB) takes that place. Relevant published literature may add information, and it becomes the basis of the discussion, with appropriate references, when the insert, labeling or IB cannot describe the risk profile or the benefit. Both subsections also separate immediate effects from long-range ones.

**Where they differ.**

| | 2.3.1 Known Potential Risks | 2.3.2 Known Potential Benefits |
|---|---|---|
| Who is affected | Participants | Individual participants or society in general |
| Named categories | Physical, psychological, social, legal, economic, or any other | Physical, psychological, social, legal, or any other |
| Added rule | Discuss alternative procedures | Exclude payment and incidental care |

The risks subsection covers what the Principal Investigator (PI) foresees. When a risk comes from a procedure proposed in the protocol, the writer describes the alternative procedures that were considered and explains why they were left out.

The benefits subsection carries an exclusion. Money paid to participants is not counted as a benefit, whether it serves as an inducement to take part or as compensation for time and inconvenience. Incidental care provided to participants is not counted either.